# Planning checklist: models, budget and monitoring for Code sessions

Before rolling out Code sessions in Claude Desktop on 3P, an administrator settles three matters of usage: which models people can pick, how many tokens they can spend, and where usage data is sent. Each has its own configuration keys, which the app passes directly to the Claude Code process in every Code session.

- [ ] **List the models, default first.** `inferenceModels` determines what appears in the model picker. New Code sessions default to the first entry, so put the model intended for everyday use at the head of the list and the alternatives after it.

- [ ] **Size the token budget for all activity.** `inferenceMaxTokensPerWindow` and `inferenceTokenWindowHours` define the budget. Code sessions have no separate allowance, because chats, tasks and Code sessions draw on the same one. An estimate based on chat use alone leaves out what coding will consume.

- [ ] **Explain when the budget is enforced.** Enforcement happens at two points: ahead of every turn, and during a turn that is in progress. Tell developers that starting a turn within budget does not exempt the rest of that turn from the limit.

- [ ] **Point OpenTelemetry at your collector.** Four keys route Claude Code's metrics and logs to a collector that the organization operates: `otlpEndpoint`, `otlpProtocol`, `otlpHeaders` and `otlpResourceAttributes`. Have the collector ready before rollout so that it receives data from the first Code sessions.